**Memo to an Argo CD team: naming and sizing Claude Enterprise MCP tunnel installs**

Please apply these rules whenever the MCP tunnel Helm chart is deployed next to an earlier install.

**Name.** The standard install name and namespace is `mcp-tunnel`. Choose a different name, still containing `mcp-tunnel`, in any of three situations:

- The `mcp-tunnel` namespace already hosts a running tunnel stack.
- With Argo CD, that name already belongs to an Application or to an earlier install's namespace. The exception is when you reuse your files after a compromise.
- You want a different release name.

A name such as `mcp-tunnel-east` then goes into each step and command for that install, and it doubles as the namespace. Other installs keep their own names.

**Existing installs.** Don't modify them. Deploying under a name that is in use can replace the stack that is running. Write the new `values.yaml` in a fresh directory so the earlier install's files remain intact.

**Size.** Every pod, called `gateway` in the chart, runs a tunnel client and the proxy. Three tunnel clients is the most that all installs of one tunnel should have together. Since `gateway.replicaCount` is 2 unless set, two installs at the default would total four. An additional install of an existing tunnel repeats its ID, domain, and routes and sets its own count. Next to an install with two pods, that means:

```yaml
tunnel:
  id: tnl_01...
  domain: abc123.tunnel.anthropic.com
gateway:
  replicaCount: 1
```

**Sign-off.** Have an Owner match the ID and domain in the file to the tunnel's page in claude.ai, because the setup component can't detect an incorrect domain.